**Compliance API coverage of artifact apps (beta)**

The Compliance API logs two kinds of event for Claude artifacts installed as apps: opening an app and access checks. Both are recorded as artifact views. It doesn't log installs, the answers users give to permission requests, or what an app does on the computer. Changes to the Install as app, App permissions, and Full access to the computer organization settings aren't logged either.